**I review vendor benchmarks fairly often, and two things I always check are the model build and whether some other model quietly handled part of the traffic. What applies to Anthropic's Sonnet 5.5 cost runs?**

For the September 24, 2026, runs reported in Anthropic's guide to optimizing for cost and intelligence on Claude Platform, the model was a pre-release build of Claude Sonnet 5.5. On your second check, no attempt in those runs was answered by a fallback model, that is, a different model responding in place of the one requested.

The results from that date therefore reflect answers from Claude Sonnet 5.5 alone, in its pre-release form. Both statements are specific to the September 24, 2026, runs. Anthropic recommends confirming its comparisons on your own tasks.